**Could you show the actual JSON? Job 12's first `running` result got an empty response from Claude, which I dropped, and now the job is done.**

Replace the running block for that async tool call with the final result alone, keeping the job ID. Your last message to the Claude API becomes:

```json
{
  "role": "user",
  "content": [
    {
      "type": "tool_result",
      "tool_use_id": "toolu_01",
      "content": "Job 12: 227 passed, 1 failed: test_login"
    }
  ]
}
```

No text about the job still running remains in the block. One exception applies to how you deliver the edit: on a message thread, a later request can't change an earlier message. In that case, make the edit in your own copy of the conversation and replay the conversation in a new thread.